PayPal's sales team has used a custom-built plugin since August 2025. The plugin was made specifically for two jobs: pipeline management and account risk review. PayPal's Claude case study reported that it saved an average of 45 minutes per sales team member per week, a figure that appears among the study's headline results.